Consider a team that grades many Claude Managed Agents (beta) sessions by identical Markdown criteria. A single upload through `client.files.upload(...)` in the Python SDK stores those criteria, and each session's `user.define_outcome` event, which sets the graded goal, refers to the file as `"rubric": {"type": "file", "file_id": rubric.id}`. Criteria can also travel inside the event itself, using the other accepted form, `"rubric": {"type": "text", "content": RUBRIC_MD}`.